Claude Code's security review GitHub action automatically flagged a flaw in a proxy system at Anthropic, according to the company's August 6, 2025 announcement. An engineer had built the proxy to enable secure management of internal credentials. The action reported that the proxy was vulnerable to SSRF attacks, and Anthropic said that it promptly fixed the issue.